All three of `storage`, `cmek` and `human_review_exemption` turn `active` for a customer applying to Anthropic for Enterprise Frontier Safeguards (EFS) after Anthropic approves the customer and the customer accepts the EFS terms in the Verification Portal. The platform checks these feature statuses on a schedule by retrieving the user profile, shown here with the Claude Platform Python SDK, where `profile_id` is the stored user profile ID:

```python
import anthropic

client = anthropic.Anthropic()

profile = client.user_profiles.retrieve(profile_id)

print(profile.programs)
```

Setting up the customer's bucket and key is the step that follows.